To speed up a flight-delay notification agent, an engineer lowered its setting to `effort=medium` and expected the timing and output-token columns to shift. Both match the previous round exactly, and she is about to send the report anyway.

The `/claude-api hillclimb` loop puts a check before that step. After each round, inspect the new row in the status table and, when using the full viewer `build-report.mjs`, in the Summary tab of `report.html` too. Every metric and performance column has to pass three tests: it is present, its value is plausible, and it is consistent with the change made in that round.

Her row fails the third test. A column that did not move the way the change predicts counts as a bug in the eval runner, so she investigates the runner before pointing anyone at the report.